An opaque cursor is the paging mechanism shared by the Spend Limits API, which is available to Claude Enterprise organizations only, and the Usage and Cost Analytics API. Results arrive in pages, so one response may hold only part of the organization. Any job meant to reach every member should set `limit` explicitly and keep reading until no pages remain. This Python SDK call sets the `limit` explicitly:

```python
increase_requests = client.beta.organization.spend_limits.increase_requests.list(
    status=["pending"], limit=100
)
```